A research lab manager is writing a short guide for colleagues who record their weekly group sessions in Wispr Flow. She wants the exact names of the operations Claude has for reaching those meetings, so that the guide is accurate.

The Wispr Flow integration in the Claude marketplace lists six tools for meetings:

```
get_meeting
get_meeting_by_calendar_id
get_upcoming_meeting
list_meeting_series
list_upcoming_meetings
search_meetings
```

By name, three begin with `get`, two with `list` and one with `search`. Two refer to upcoming meetings: the singular `get_upcoming_meeting` and the plural `list_upcoming_meetings`. One, `list_meeting_series`, refers to a series, and the Wispr Flow listing says Claude can extract from a series of meetings as well as from one recording. Her guide can add that colleagues ask in natural language once Wispr Flow is connected.